A media company's spreadsheet exporter is supposed to reproduce the per-product rows that administrators see on the Security posture page for their Claude Enterprise organization. The developer keeps adjusting her grouping code, and the rows never line up. Her data comes from the Compliance API's Security posture results endpoint, `GET /v1/compliance/organizations/{organization_id}/security_posture`.

The page groups controls by product, and the response does not carry what is needed to rebuild those groups. Its sole grouping field is `section`, with values such as `identity_access`, and the page does not form its groups from sections alone. Tallying by `section` is valid, provided readers know that the rows will differ from the page's. In Python, with `posture` as the parsed response:

```python
from collections import Counter

rows = Counter((c["section"], c["rating"]) for c in posture["controls"])
```

She can title the sheet "Controls by section" to set that expectation.